`amount` can be `null` on a spend limit returned by List Spend Limits (`GET /v1/organizations/spend_limits`), which is a beta endpoint of the Claude API requiring the `anthropic-beta` value `spend-limit-reads-2026-09-26`. A null value means that no numeric cap is configured at that limit's scope, the scope being what the limit applies to. It does not settle whether a limit applies; the effective report is the place to check that.